In a chess training app, tapping "What's this?" beside a term such as "zugzwang" sends one question to Claude and shows one answer. Nothing gets saved, sent or changed. The developer copied an agent template that declares functions and loops over calls, and now can't work out what function to put in it.

The blank is a sign that no function belongs there. Tool use on the Claude API lets Claude request an operation that the application or Anthropic's servers then run. One-shot Q&A with no side effects is a poor fit for it: with nothing to run, a tool has nothing to do.

The developer can drop the `tools` array and the loop on `stop_reason == "tool_use"`, send the question as a single request and show the text of the reply. A later feature that writes to the player's study record has a side effect and would need a tool.